# Existing category or new category? Registering a tool in agent-sdk-workshop

After writing a `@tool` function for the agent-sdk-workshop shared library (Python Agent SDK), you choose where it belongs. Both choices involve the same two structures. One is a server, which the SDK's `create_sdk_mcp_server()` builds from `name`, `version` and a `tools` list of functions. The other is `TOOL_CATALOG`, a dict in which each category name points to a tuple: the category's server first, then a list of the full names of its tools.

**Choose an existing category when one fits the tool.** Two edits are needed. Put the function in the `tools` list of that category's server, and put its full name in that category's name list in the catalog.

```python
knowledge_server = create_sdk_mcp_server(
    name="knowledge", version="1.0.0",
    tools=[search_knowledge_base, read_document, send_slack_message],
)

TOOL_CATALOG = {
    "knowledge": (
        knowledge_server,
        [
            "mcp__knowledge__search_knowledge_base",
            "mcp__knowledge__read_document",
            "mcp__knowledge__send_slack_message",
        ],
    ),
    ...
}
```

**Start a new category when none fits.** Create another server that contains the tool, then add a new catalog key that maps to this server and its tool names.

```python
notifications_server = create_sdk_mcp_server(
    name="notifications", version="1.0.0",
    tools=[send_slack_message],
)

TOOL_CATALOG = {
    ...
    "notifications": (
        notifications_server,
        ["mcp__notifications__send_slack_message"],
    ),
}
```

The function `send_slack_message` is the same in both examples, and only its registration differs. The first route extends two lists that already exist, while the second adds one server and one catalog entry.